When a shared component or design token changes, every screen updates, and any new screen is designed from that same set of components and tokens. This behavior follows from treating the design system as the single source of truth, which is how Subframe, the design plugin listed in the Claude marketplace, describes the design systems users build in it.